**Medgate and Claude Code: before, during and after the pilot**

This timeline follows Anthropic's case study of Medgate, a telemedicine provider that operates in Switzerland and Germany.

**Before the pilot.** Medgate's engineers were under mounting pressure to develop faster without losing the reliability that healthcare demands. The backlog of features kept growing, and regulatory requirements kept evolving. Stefan Vogel, Head of Product Development, described the situation this way: "Our development cycles were becoming bottlenecks to healthcare innovation." He added: "We needed to deliver faster while ensuring our existing systems remained bulletproof."

**During the three months.** Medgate tested Claude Code, Anthropic's AI coding product, together with the consulting firm OWT. The work went beyond writing code and reached into project management. Claude Code analyzed Azure DevOps issues and Jira tickets, generated implementation plans automatically, and split complex healthcare features into manageable tasks.

**At the end of the pilot.** Results had come from several technology areas. The case study names three of them: analytics platforms that process patient interactions, backend systems, and complex integrations with external healthcare systems.

**After the pilot.** Medgate chose to extend Claude Code, along with OWT's methodology, to its whole engineering organization. "We're developing at startup speed with enterprise reliability," said Medgate CTO Paul de La Rochefoucauld. He also said that the company's "ability to respond to changing healthcare needs has been completely transformed."